**Getting an invitation versus creating invite links in Zoom**

An app that wants a meeting's invitation reads it with `GET /meetings/{meetingId}/invitation`. An app that needs invite links for the meeting creates them on a separate path and with another method, `POST /meetings/{meetingId}/invite_links`. The Meetings reference in the Zoom plugin for Claude, part of anthropics/knowledge-work-plugins and generated from the official Zoom API Hub `paths` object, names the first of these Zoom Meetings API operations `meetingInvitation` and the second `meetingInviteLinksCreate`.